**No revenue, but outside users**

A birdwatching nonprofit offers the public a Claude-powered question-and-answer service and charges nothing for it. While its volunteer developer links the AWS account in Anthropic's Verification Portal, a question appears about what the account is used for. With no paying customers, the developer leans toward **Internal use**.

Price doesn't decide the answer. **Customer use** covers a product or service that people outside your business use, even if it's free. **Internal use** means assistants, coding help, or data analysis for you or your team. Members of the public use this service, so the developer selects **Customer use**.

The portal can ask this for AWS accounts and Google Cloud projects. Some access levels work only with **Internal use**, and changing the answer later takes Anthropic support.